`slack_channels.update` responds with the Slack channel and the Claude Tag settings stored on it. Values that the channel inherits from its workspace or from the organization's Slack defaults are absent. After this Python call to the Claude Tag API (beta, Claude Enterprise organizations only), the returned object has no instructions, although any inherited instructions still apply to Claude:

```python
client = anthropic.Anthropic()

channel = client.beta.organization.claude_tag.slack_channels.update(
    "slch_011CZkZmRt4vNq8sHbYw2KdX",
    settings={"instructions": None},
)

print(channel.settings.instructions)
```